The object form of `model` is where a Claude Managed Agents (beta) agent carries its model-level settings. An agent is a reusable, versioned configuration, and its required `model` field accepts either a plain ID string such as `"claude-opus-5-6"` or an object. The object holds `id` together with three optional settings: `effort` for the effort level, `speed` for fast mode, and `inference_geo` for the inference geography. All three are set the same way, as keys beside `id`:

```json
{"id": "claude-opus-5-6", "speed": "standard", "effort": "high", "inference_geo": "global"}
```